**Comparing four skills in the Rootly plugin for Claude by evidence and output**

The Rootly plugin for Claude contains seven skills: `alert-triage`, `deploy-check`, `incident-communications`, `incident-response`, `on-call`, `retrospective`, and `service-health`. Four of them are compared here by their subject, what they draw on, and what they produce.

| Skill | Subject | Draws on | Produces |
|---|---|---|---|
| `deploy-check` | A proposed deploy | Diff, review and test evidence, rollout safeguards, Rootly incident context | GO, CAUTION, or NO-GO with reasons |
| `service-health` | A service | Errors, latency, traffic, and their baselines | An assessment of down, healthy, or deteriorating |
| `on-call` | Coverage and personal shifts | Schedule, workload, expertise, and explicit availability, for coverage changes | Lookups, shift handoffs, recommended coverage changes |
| `retrospective` | A post-incident review | Sourced metadata and impact evidence, which the review includes | A review that also has a timeline, facilitation questions, and action proposals |

Both `deploy-check` and `service-health` sort their subject into one of three results, but they look at different things. The first concerns a change that has not yet gone out and is meant for use before deploying, for example, a branch or PR. The second concerns a service's condition and suits zero-traffic questions, recurring spikes, health checks, and trends.

The other two skills prepare material for people to use. With `on-call`, that material includes shift handoffs. With `retrospective`, it is a Rootly post-incident review, and the skill is intended for retrospectives and incident action-item reviews.